**Besides the conversation, does a self-hosted Managed Agents server attach any identifiers when it calls the Claude API?**

Yes. When the server in a self-hosted Claude Managed Agents deployment makes a model call to the Claude API, the call carries three IDs: the ID of the session it belongs to, the ID of that session's agent, and the ID of that session's environment.

They travel in addition to the conversation so far, which includes tool inputs and tool results. The Claude API is the default inference provider (the place your server sends model calls), so these IDs are sent in a default setup.